`cmek_preserve` is an activity type on the Claude Platform Compliance API Activity Feed. Under Access Transparency, the feature that gives an organization an audit record of human access to its data by Anthropic personnel, this event is written when Anthropic keeps specific content past the standard retention window. Such preservation is rare. One example is a safety review confirming severely harmful content that an ongoing investigation still needs. The event makes the preservation a logged action that the customer can see.